HIPAA coverage for local Claude Code and Claude Cowork is offered on request, and Anthropic makes it available to organizations that have an Anthropic account team. Getting it takes two steps on a HIPAA-ready Claude Enterprise plan. First, the organization asks its account team to make the HIPAA configuration available. After that, the organization's Primary Owner applies the configuration.